The Candid plugin, according to its Claude marketplace listing, brings Candid's nonprofit and funder data, which the listing calls "comprehensive," directly into Claude. Three uses are named there: searching millions of organizations, discovering funding opportunities, and accessing expert knowledge and social sector news. The listing says all of this happens "through natural conversation."